Pasting role definitions from memory is tempting when a municipal transit helpdesk bot loses the IAM roles that let Anthropic into its Amazon S3 bucket. The team provisioned them with a home-grown deployment tool, so there is no CloudFormation stack or Terraform folder to fall back on.

With customer-owned storage for Enterprise Frontier Safeguards (EFS), a beta feature of Claude Platform, the roles have to be restored exactly as they were. For a setup made with your own tooling, create the roles again under the same names. Take the trust policies and permissions from the file that came from the **Connect storage** dialog.

If nobody kept that file, contact your Anthropic account team. Once the roles are back, new objects under `slab/` or `safeguards-data/slab/` while requests are sent show that writes are arriving.